**`GET /v1/organizations/analytics/cost`**

`GET /v1/organizations/analytics/cost` is the cost report of the Claude apps gateway admin API, available on gateway v2.1.317 or later. It returns spend in USD cents for a range of up to 31 days from `starting_at`, a required timestamp. The other accepted query parameters are `ending_at`, `time_bucket_width`, `group_by[]`, `actor_ids[]`, `rbac_group_ids[]`, `order_by`, `order`, `limit`, and `page`. Here `$STARTING_AT` holds the timestamp:

```bash
curl -sS -G https://claude-gateway.internal.example.com/v1/organizations/analytics/cost \
  -H "x-api-key: $GATEWAY_ADMIN_WRITE_KEY" \
  --data-urlencode "starting_at=$STARTING_AT"
```